**A conversation before letting Claude edit the production repository**

Two engineers discuss a Python application that gives `claude-opus-5-6` the text editor tool, `str_replace_based_edit_tool` (type `text_editor_20250728`, for Claude 4 and later models).

**Ines:** The edit commands work. What's left before we point this at production code?

**Daniel:** Backups come first. The application should copy a file before Claude may edit it, and that matters most for important or production code. The copies belong in a directory outside the ones Claude can edit.

**Ines:** And afterward?

**Daniel:** We verify every change, either by running tests or by checking that the code still works as expected. Here is a starting check.

```python
import ast

def verify_changes(file_path):
    try:
        if file_path.endswith(".py"):
            with open(file_path, "rb") as f:
                ast.parse(f.read(), file_path)
            return "Syntax check passed"
        return "No checks defined for this file type"
    except (OSError, SyntaxError, ValueError) as e:
        return f"Verification failed: {e}"
```

**Ines:** So it opens `.py` files in `"rb"` mode and parses them for syntax errors. What about a Markdown file?

**Daniel:** That gets "No checks defined for this file type". If an `OSError`, `SyntaxError` or `ValueError` is raised, the function returns "Verification failed:" followed by the exception.

**Ines:** Anything to tell the people who write the requests?

**Daniel:** Ask them to name the file or the issue, since clear context helps Claude identify the right files and make appropriate changes. "Can you fix my code?" gives little to work with. "There's a syntax error in my primes.py file that prevents it from running. Can you fix it?" is the kind to imitate.